Comparing what Claude Haiku 4.5 costs against several other Claude models calls for more than base input and output prices. The Batch API discount matters, and so do prompt caching rates, especially since the price of a cache read differs by model. All of these appear in one full price list at https://platform.claude.com/docs/en/about-claude/pricing, the Pricing page of the Claude Platform documentation.